**Getting a pull request's diff, comments and CI status into Claude Code**

To have Claude Code look at a pull request's changes, what reviewers have said about it, and the status of its CI, supply the pull request's link. Claude Code pulls in the diff, the review comments and the CI status, and its next step is to read each changed file within the full context of the repository. With the GitHub CLI authenticated (a one-time `gh auth login`), all of this is triggered by the `/pr` command followed by the URL.